Someone who spends the day in Excel, PowerPoint, Word, or Outlook and wants Claude's help inside those apps is looking for a group of add-ins built for Microsoft 365. These Claude-powered add-ins operate within the four apps, one for spreadsheets, one for slides, one for documents, and one for email. Together they go by the name Claude for M365, where M365 stands for Microsoft 365.